To retrieve the details of one session through the Zoom Cobrowse SDK API, a caller sends a GET request to the path below, which sits under the base URL `https://api.zoom.us/v2` and identifies the session through `{sessionId}`.

```
GET /cobrowsesdk/sessions/{sessionId}
```

In the endpoint inventory kept by the partner-built Zoom plugin for Claude, the file `cobrowse-sdk-api.md`, this operation has the ID `Getasession`.